Dana manages developer tooling at a logistics company and approves most Claude Code plugins quickly. A teammate asks her to add one that "tidies up shell commands automatically," and she wonders whether it needs a closer look than usual.

It does if the plugin contains a mod. A mod is a plugin that runs code inside Claude Code with the permissions of the user who installed it, and it isn't sandboxed. Running inside Claude Code gives it more reach than the other parts of a plugin. It sees every prompt and every tool call, it can change them, and it can allow or deny a tool call before a permission prompt appears.

Mods are on by default in Claude Code v2.1.286 and later. Dana can inspect this one without running it by pointing `claude plugin validate` at the plugin's directory.